**Activities that must be redesigned first**

Two findings lead Anthropic's privacy triage tool in claude-for-legal to say that a processing activity has to be redesigned before it goes any further. One is a conflict with the company's privacy policy. The other is the absence of a lawful basis for the processing as it was described. The `use-case-triage` skill of the `privacy-legal` plugin gives either situation the classification STOP.